**I finally got a campaign brief the way we like it in Claude Cowork. Do my teammates and I have to re-explain all our rules every time?**

No, save the work as a custom skill. After telling Claude your own rules for the task, such as your brand voice and metrics framework, send:

```
Make what we've done in this task so far into a skill called /campaign-brief.
```

Review the skill, and save it if Claude hasn't already. From then on `/campaign-brief` runs with your standards, carrying your template, brand voice, and metrics framework. Share it with teammates so every campaign owner starts from the same structure and stakeholders see one consistent brief format.